An interior designer's assistant has to use a furniture retailer's online room planner. Half of the page is ordinary fields for wall length and ceiling height. The other half is a drawn floor plan where position on the screen is what matters. The developer wonders whether two separate tools are needed.

One is enough: the browser use tool on Claude Platform, enabled with `{"type": "browser_toolset_20260801"}` in a Messages API request's `tools`. It lets Claude navigate, read, and interact with webpages by two routes. The first is page structure: the accessibility tree, elements, forms, and tabs. The second is visual: screenshots and viewport coordinates.

Structure suits the measurement form, and a screenshot with coordinates suits the drawing. Both `read_page` and `screenshot` are among the toolset's default member tools. The browser itself is run by the developer's application.